Viktor administers servers over SSH and runs Claude Code inside tmux on a remote machine. The pull request number in the footer comes through as a link, and he would prefer ordinary characters there.

That footer item is Claude Code's PR badge, a label such as "PR #446" that appears on a branch with an open pull request. Claude Code renders the badge as a hyperlink even when it can't detect hyperlink support in the terminal, and failed detection is common over SSH or in tmux. To render the badge as plain text, Viktor sets the `FORCE_HYPERLINK` environment variable to `0`:

```bash
FORCE_HYPERLINK=0 claude
```

The same value also keeps issue references such as `owner/repo#123` in Claude's replies as plain text.